By default, Claude Opus 4.8 responds with thinking turned off. A developer who wants this model to think must opt in explicitly in the Claude API request. The opt-in is the `thinking` setting with its type set to adaptive, written `thinking: {type: "adaptive"}`, and the feature it enables is called adaptive thinking.